# Mini-spec: routing streamed text and input JSON to separate outputs

**Requirement.** A command-line tool built on the Claude SDK tool runner (beta), which executes tools automatically, streams its turns. Text goes to standard output. Partial input JSON, which also arrives in the event stream, goes to standard error. In each snippet, `runner` is a tool runner already created for `claude-opus-5-6`.

**Ruby.** The event class tells the two kinds apart. `Anthropic::Streaming::TextEvent` exposes `event.text`, and `Anthropic::Streaming::InputJsonEvent` exposes `event.partial_json`.

```ruby
runner.each_streaming do |stream|
  stream.each do |event|
    case event
    when Anthropic::Streaming::TextEvent
      print event.text
    when Anthropic::Streaming::InputJsonEvent
      $stderr.print event.partial_json
    end
  end
  puts
end
```

**Go.** The distinction lies one level deeper. An outer type switch on `event.AsAny()` finds content block deltas, and an inner one separates `BetaTextDelta` from `BetaInputJSONDelta`. The runner must come from `NewToolRunnerStreaming`, and `err` is checked in both loops.

```go
for events, err := range runner.AllStreaming(ctx) {
	if err != nil {
		log.Fatal(err)
	}
	for event, err := range events {
		if err != nil {
			log.Fatal(err)
		}
		switch eventVariant := event.AsAny().(type) {
		case anthropic.BetaRawContentBlockDeltaEvent:
			switch deltaVariant := eventVariant.Delta.AsAny().(type) {
			case anthropic.BetaTextDelta:
				fmt.Print(deltaVariant.Text)
			case anthropic.BetaInputJSONDelta:
				fmt.Fprint(os.Stderr, deltaVariant.PartialJSON)
			}
		case anthropic.BetaRawMessageStopEvent:
			fmt.Println()
		}
	}
}
```

**C# variant, text only.** This build prints text and skips everything else. For each `streamEvent` read from the inner streams of `runner.Streaming()`, it narrows twice, much as Go does: first to a content block delta, then to a text delta.

```csharp
if (
    streamEvent.TryPickContentBlockDelta(out var deltaEvent)
    && deltaEvent.Delta.TryPickText(out var textDelta)
)
{
    Console.Write(textDelta.Text);
}
```

**Acceptance.** Line breaks come from `puts` after each Ruby stream and from `BetaRawMessageStopEvent` in Go.